Trade, liquidity and pricing data from decentralized exchanges (DEXs) and automated market makers (AMMs) is the subject of one methodology playbook in the Allium blockchain data plugin for Claude. Perp DEXs like Hyperliquid fall within it, as do the aggregators 0x and 1inch and the venues Uniswap, PancakeSwap, PumpSwap/Pump.fun, Orca and Pendle. In the plugin's marketplace listing, this playbook is the component `dex-analysis`.